# Reading two streams: an annotated trace of a subagent's call

This trace comes from an imagined Claude Managed Agents session with async tools (beta, header `managed-agents-2026-04-01`). The primary thread has delegated a file cleanup to a subagent, which works on its own thread with its own event stream.

**1. Primary stream: the subagent's call appears.** The subagent's script made a call that needs the developer's answer. Such a call is delivered to the primary thread's stream immediately. Session webhooks work with async tools, but a given call might trigger none, so the absence of a webhook here proves nothing.

**2. Subagent stream: the result appears.** When the server writes a result for that call, it goes to the subagent's stream. A client that watches only the primary stream sees the request and may miss this result.

**3. Primary stream, failure path: an error copy appears.** If the developer denies the call or the server closes it, the primary stream also gets a copy of the error result. The order isn't guaranteed, because the copy can precede the event for the call itself. Before starting any call, the client should confirm that it holds no result for it. When the subagent's thread has been archived, the copy might never come.

**4. A quiet stretch.** The subagent has read the script's output but sent nothing back to the primary thread. The server can prompt it to reply one time, and that reminder adds a model request.

**5. The final reply.** It reaches the primary thread only after the subagent's turn ends. Anything that arrives from the subagent earlier is a message that it sent along the way.